`server_tool_results` is an optional block in the `anthropic_beta_agent` resource of the Anthropic Terraform provider, the resource that defines a Claude Managed Agents agent. Its full path is `tools.agent_toolset_20260401.configs.web_fetch.url_sources.server_tool_results`. The block decides which results from the `web_search` and `web_fetch` tools contribute URLs that may be fetched. It takes one of four options: `all`, which is the default, `none`, `only` or `except`. Any name placed in an `only` or `except` list must be "web_search" or "web_fetch".

```terraform
# inside tools.agent_toolset_20260401.configs.web_fetch.url_sources
server_tool_results = { only = { tools = [{ name = "web_search" }] } }
```